Riverside's connector for Claude, which links Claude to the Riverside video and podcast platform, comes with tools for layout, branding and overlays. Its Claude marketplace listing includes the following names:

```
editing_apply_brand
editing_get_brand
editing_apply_smart_layout
editing_get_layout
editing_add_lower_third
editing_add_text_overlay
editing_insert_overlay
editing_get_captions_presets
```

The listing also says that Claude, once connected, can add captions and branding to the user's content.